**grtwo-docs: connection and subscription requirement**

The grtwo-docs plugin for Claude, which publishes and manages shareable documents, connects with OAuth, an authorization protocol, using the user's grtwo-docs account. Its listing in the Claude marketplace on claude.com also sets a condition on use: the plugin requires a Pro or Pro Plus subscription. A user therefore needs both a grtwo-docs account to connect with and one of those two subscriptions.